Showing users what an agent is doing between tool calls works differently on Claude Fable 5.2 than on Claude Opus 5, where that narration arrives in `text` blocks. Claude Fable 5.2 puts it in `thinking` blocks, no more than one before each tool call, so the interface renders whichever non-empty `thinking` blocks sit between `tool_use` blocks. To receive the narration as text with reasoning hidden, use the beta value `"updates"`; to receive both, use `"summarized"`. Either value is set on `thinking.display`.